**Risk register: adopting a customer-managed encryption key with Claude**

Scope: with customer-managed encryption keys (CMEK), we create a key in our own AWS KMS, Google Cloud KMS, or Azure Key Vault, and Anthropic encrypts certain stored data with it. This register lists what could go wrong and how we respond.

| ID | Risk | Why it exists | Response |
|---|---|---|---|
| R1 | We attach the wrong key. | An attached key can't be removed, and it can't be swapped for a different key. | A second person confirms the key before anyone attaches it. |
| R2 | We assume older data is covered. | The key protects data written after it takes effect and nothing written earlier. | Note when the key takes effect, and describe coverage from that point on. |
| R3 | Someone deletes the key during a cloud cleanup. | Anthropic can't recover data protected by a deleted key. | Limit who may delete the key, and label it clearly. |
| R4 | Someone disables the key by mistake. | Within about an hour, Anthropic can no longer decrypt the protected data. | Alert on any change to the key's state. |
| R5 | A feature that we rely on behaves differently. | CMEK can turn features off or change them, depending on the product in use. | Check each feature against our product's CMEK coverage first. |
| R6 | A second feature appears unannounced. | Attaching a key can turn on Access Transparency, for one workspace or for the entire organization. | Learn which scope applies to us, and tell the affected teams. |

R1 and R3 rank highest because neither has an undo. R5 and R6 need an answer before the attachment date, since R1 means that we can't back out by detaching the key afterward.